For part of a certificate option change, a Claude Enterprise MCP tunnel is served by an old install and a new one together. Plan for two consequences: a given request may arrive at either install during that overlap, and the tunnel limits are measured against both. The overlap exists because the option is switched by bringing up a second install configured with it and then taking away the first. That second install is the replacement install.